**I need to map Claude Enterprise groups to their roles for an access review. Does that take one request per group?**

No, the list response already has it. Each `rbac_group` object from `GET /v1/organizations/rbac_groups` carries `role_ids`, the IDs (prefixed `rbac_role_`) of its attached roles, alongside `id`, `name`, `source_type`, `created_at` and `updated_at`. The groups sit in `data`, beside the paging fields `has_more` and `next_page`. The call needs `read:rbac_groups`.

```json
{
  "data": [
    {
      "type": "rbac_group",
      "id": "rbac_group_01UvWxYzAbCdEfGhIjKlMn",
      "name": "Engineering",
      "source_type": "direct",
      "role_ids": ["rbac_role_01CdEfGhIjKlMnOpQrStUv"],
      "created_at": "2026-03-18T10:01:42Z",
      "updated_at": "2026-05-02T08:55:09Z"
    }
  ],
  "has_more": false,
  "next_page": null
}
```